**Claude Platform on AWS: languages, agents, both?**

*On Claude Platform on AWS. Need Hindi and Spanish, with plain messages and with agents. Covered?*

Yes, on both counts. Claude Platform on AWS offers multilingual support for all models through the Messages API and through Managed Agents. Two other platforms have the same coverage: the Claude API and Claude Models on Google Cloud (Anthropic managed). In both APIs the capability is always on.

Take care not to confuse Claude Platform on AWS with Amazon Bedrock. On Amazon Bedrock and Amazon Bedrock (bedrock-runtime), multilingual support is listed for the Messages API only, again for all models, with no Managed Agents entry. Since performance varies by language, test your Hindi and Spanish flows separately.